**Why a command from a chat thread, routine or webhook gets a short notice**

A routine, a webhook, or a chat thread that relays a certain Claude Code command receives only a brief notice declining it, and this holds even when the thread is the user's own. Claude Code 2.1.284 introduced that behavior for `/recap`. Nothing changed for the other entry points: the terminal, the Claude apps, Remote Control, `-p` and an SDK host all still run `/recap` as they did earlier.